**Three tunnels, one unknown token**

Consider a Claude Enterprise organization with three MCP tunnels, where the sole concern is that an intruder got into an Owner's account. A check of all three turns up an unknown token on one of them. That tunnel is archived and goes through the remaining steps, while the other two are not archived. An unknown certificate would lead to the same outcome. Had all three been clean, the response would have ended there, with the engineer informed. This check-first rule applies when only an Owner's account could be compromised.